A benchmark nears saturation when models stop failing its tasks, and that happened to one trading firm's analysis eval after Claude Opus 5.5 caught the rounding of nanosecond timestamps. No earlier model had picked up on that item in any eval, according to Senior AI Engineer Rohan Mirchandani, and it had been among the last points of consistent failure. The firm, Optiver, planned to respond with a harder eval covering the same domain.